A summary retry on a Claude API message thread means sending the same request again after threshold compaction (beta) returned a `compaction` block with `null` content. A continue request keeps the same `previous_message_id`. The API then makes another summary call, which might fail again, for example when the request has `tools`. After `stop_reason` `"refusal"`, the repeat might be refused too. In that case prefer writing your own summary, provided no async tool call is running, or sending the full conversation without `thread`.